Building and styling a map, editing the features on a layer, or running structured SQL and spatial analysis over geographic data are all tasks that Claude can perform for a GIS Cloud user. Claude can also add new features, query existing ones, and render the result as a live interactive map. These abilities come from the GIS Cloud MCP server, described in GIS Cloud's plugin listing in the Claude marketplace.